`typ`, `agent_id`, and `resource` are three values that Keycloak leaves unchecked when it accepts workload authorization grants, the grants that a self-hosted Claude Managed Agents deployment signs. Each one has a replacement in the realm setup:

| Unchecked value | Replacement in Keycloak |
| --- | --- |
| `resource` | A realm dedicated to one deployment's agents and one MCP server with one tenant |
| `typ` | A required `platform` claim |
| `agent_id` | A separate user for every agent and subagent |

Since the setup steps exist to close these gaps, the Keycloak administrator performs every one of them.